**Keep the first running result short**

The first running result of an async tool call in the Claude API is the `tool_result` with `"status": "running"` that your application sends right away for a slow custom tool. Keep it brief. On models that support async tools, content that reads like a final outcome can lead Claude to treat the call as finished. Send the work's output in late results, which are `tool_result` blocks added later with the earlier call's `tool_use_id`. Text from sources outside your control should stay out of that first result.